Dreams are a research preview feature available on select Claude models. They are offered through the Managed Agents API on the Claude API. Each dream is an asynchronous job in which Claude reads an agent's existing memory store together with past session transcripts and produces a separate, reorganized memory store. Access to the preview can be requested at https://claude.com/form/claude-managed-agents.